Five platforms offer Claude Mythos 5.2 to verified organizations, and they use two model IDs between them:

- Claude API: `claude-mythos-5-2`
- Microsoft Foundry: `claude-mythos-5-2`
- Claude Models on Google Cloud (Google managed): `claude-mythos-5-2`
- Claude Models on Google Cloud (Anthropic managed): `claude-mythos-5-2`
- Amazon Bedrock (bedrock-runtime): `global.anthropic.claude-mythos-5-2`

Bedrock is the only platform in the list whose identifier differs, and the difference is the `global.anthropic.` prefix.